Salesforce and Microsoft 365 (Outlook, Teams, SharePoint) are included connectors in the sales plugin of Anthropic's knowledge-work-plugins repository. Being included does not make them usable right away: an organization's admin enables each one in Claude before people can sign in. In the case of Salesforce, enabling it includes setting up the organization's Salesforce app.